# Five mistaken beliefs about Claude's web search limits and output

Each belief below concerns the `web_search` tool in the Claude Messages API.

**"Setting `"response_inclusion": "excluded"` lowers my token usage."** It doesn't. The setting, which needs `web_search_20260318` or later, removes nested `server_tool_use` and result block pairs from the API response after a completed code execution call has consumed them. Claude was reading the code's output, not those blocks, so the token count is unaffected. The setting suits agentic workflows that don't need the raw search content.

**"With `"excluded"`, I'll never see a search result block."** Two kinds still come back whole: results of direct calls, and results from a code execution call that paused before it completed. The API keeps them so that the next request can include them.

**"`max_uses` resets on every request."** The cap on searches covers a turn, and a turn can stretch over several requests. Resuming after `pause_turn` continues the turn, and so does a request whose last message holds nothing but `tool_result` blocks. Searches made earlier in that turn count toward the cap.

**"Then every earlier search in the turn counts."** There is an exception. Searches that an earlier request ran from code execution through dynamic filtering, the feature of `web_search_20260209` and later in which code filters results before they reach the context window, are not carried forward against the limit.

**"`max_uses` is always a ceiling for the whole turn."** Resumable Messages, in beta, works differently. When a resumption token resumes the turn, the limit is applied per request, and the turn as a whole can make more than `max_uses` calls.